**Q: I heard Anthropic added something called "message threads" to its API. When did that come out, and is it generally available yet?**

Anthropic announced message threads on November 2, 2026, and at that point the feature was in public beta on the Claude Platform rather than generally available. It is an addition to the Messages API that lets an agent send its conversation once and afterwards send only what is new on each turn. Anthropic introduced it as a way to make long-running agents faster, since those agents would otherwise resend their full conversation history with every request.